Customers of Andre's furniture shop are signed in to his Claude connector with permission to read their orders. When one of them asks Claude to change a delivery, the call fails, and his support page tells people to disconnect and start over.

The MCP specification's Step-Up Authorization Flow replaces that workaround. When a signed-in user calls a tool that needs a scope (a named permission) that their token lacks, the MCP server can ask Claude to re-authorize them instead of failing the call. From the gate in his HTTP handler that guards protected tools, Andre returns this response:

```http
HTTP/1.1 403 Forbidden
WWW-Authenticate: Bearer error="insufficient_scope", scope="orders:write"
```

Claude prompts the user to re-authorize and, on consent, retries the same tool call with the new token. The header is essential, because Claude surfaces any `403` without `error="insufficient_scope"` as a terminal error. The `scope` value should list every scope that the user still needs.